A language school holds conversation classes online, and its web developer wants a small label that stays current with the caption settings, such as the language in use and whether translation has started.

The Zoom Video SDK for Web fires `caption-status` when caption status changes. Only one field is required, the boolean `autoCaption`. The other four are optional: `language` and `sessionLanguage` are strings, `lang` is a number, and `translationStarted` is a boolean. Because those four can be missing, the label code should check each one before displaying it.

```typescript
client.on('caption-status', (payload: {
  autoCaption: boolean;
  language?: string;
  lang?: number;
  sessionLanguage?: string;
  translationStarted?: boolean;
}) => {});
```

This payload is listed under live transcription events in the events reference of the Zoom plugin, a partner-built Claude plugin in the anthropics/knowledge-work-plugins repository.